To locate the real bottleneck in an engineering organization, Anthropic's Applied AI team teaches a mapping exercise built around a single change. The map begins at the idea and ends when that change reaches production. This technique is one of the listed learning topics of "From Claude Code to an AI-native SDLC", an on-demand Anthropic webinar on moving the software development lifecycle from first use of Claude Code to an AI-native process.